A logistics startup has a provisioning script that creates a new Claude workspace for each warehouse team and attaches the company's AWS KMS key in the same step. The company has now restricted that key to a named list of workspaces, and the script's order of operations needs to change.

With customer-managed encryption keys (CMEK) on Claude Platform, a workspace-limited key policy lists workspaces by compartment ID, and that ID must be in the policy before the key is attached to the workspace. For a new workspace the sequence is:

1. Create the workspace without the key.
2. Get its compartment ID, which the Get Workspace endpoint returns as `compartment_id`.
3. Add the ID to the `kms:EncryptionContext:anthropic:compartment_uuid` list in the AWS KMS key policy.
4. Attach the key to the workspace.

An existing workspace follows the same rule: policy update first, attachment second.